Workload Identity Federation is a Claude Console feature. With it, your organization registers your identity provider, the service in your own infrastructure that signs short-lived JWTs for your back end. The purpose of the registration is that Anthropic accepts JWTs signed with your keys. The term appears with this meaning in Claude Platform OAuth, which is a beta service.